A developer building a support tool on Claude has rewritten the opening of his prompt four times, each version longer and more hedged than the last. He wants a simple test for deciding whether an opening line is good enough.

Two principles govern the first line of a prompt to Claude: clarity and directness. Together they mean using simple language that leaves no room for ambiguity about what Claude should do. Clarity covers the wording: plain terms and an exact statement of what is wanted. Directness covers the structure: an instruction instead of a question, beginning with an action verb.

He can check his draft against both. "Maybe look at this ticket and see what you think" fails on each count, while "Write a two-sentence summary of this support ticket" passes.